The evidence block of the supplier-caused flag contract, part of Anthropic's claude-for-manufacturing plugin, has three required fields. `evidence_for` is a list of strings, each citing its source. `evidence_against` is also a list of strings, which may be empty but must be present. `escape_occurred` is a boolean recording whether nonconforming parts reached a customer. A further field, `lot_clustering_observed`, records whether failures clustered by material lot; it can be null and is marked "Degrades" rather than required.